`supplier-quote-request` in Anthropic's Claude for Manufacturing plugin runs a sourcing loop but never awards the business. It picks candidates from the approved supplier list and drafts one email per supplier for the buyer to send. A tracker chases suppliers who stay quiet without ever closing the event on them. Each bid is read into one shape with its omissions listed, and the skill gives a side-by-side comparison per quantity break with a recommendation. Once the buyer decides, it records who and when, and the winning price enters the quote as a sourced outside-processing line.